OAuth user tokens in the PagerDuty API are sent with the Bearer scheme in place of the `Token token=` form. The endpoint reference of the pagerduty-api skill in Anthropic's claude-tag-plugins repository records this as the one authentication detail that the skill's SKILL.md does not cover, and states that everything else about the request is identical.

```
Authorization: Bearer <token>
```